On Monday a data analyst finds that Claude no longer knows her coding style, and she can't switch the behavior back on in her settings. Oddly, one of her projects still seems to carry its context.

That pattern fits an owner turning memory off for her Claude Enterprise organization, which Owners and Primary Owners of Team and Enterprise plans do in Organization settings > Capabilities. Claude then stops using and saving memory for all users, and users can't turn it back on for themselves. The switch has exceptions. It doesn't apply to Claude products that have their own memory, like Claude Tag and Claude Science, and some projects also keep using their own project memory, which can explain what she sees. To get memory back in her regular chats, she needs an owner to turn it on again.